One failed query does not end a chat session in the Kotlin tutorial client for the Model Context Protocol (MCP). When handling a query throws, the user sees `Error:` followed by the exception's message and gets a new prompt. The session stops in two cases: input ends, so `readlnOrNull()` returns null, or the user types `quit`, in any letter case and with any surrounding spaces. All of this lives in `suspend fun chatLoop()`, whose loop body wraps the call to `processQuery(message)`, the function that queries Claude, in `try-catch`:

```kotlin
val message = readlnOrNull() ?: break
if (message.trim().lowercase() == "quit") break

try {
    val response = processQuery(message)
    println("\n$response")
} catch (e: Exception) {
    println("\nError: ${e.message}")
}
```